A travel agency's itinerary builder lets staff type corrections while Claude assembles a trip document. Most corrections go through, yet some come back with a 400 error.

The session's state explains the failures. The itinerary runs in Claude Managed Agents (beta) as an outcome, a deliverable defined by a `user.define_outcome` event and graded against a rubric, and each correction is a steering `user.message`. A session that is waiting on the client (`stop_reason: requires_action`) or paused at its budget (`budget_reached`) accepts only settle events. A steering `user.message` sent in either state returns a 400, and so does a chained `user.define_outcome` for the next deliverable.

The app should check for those two states and hold corrections while they last. One exception applies: with async tools, a steering `user.message` is usually accepted at `requires_action`.